**How to check a Zoom Scribe integration for drift**

Zoom Scribe is a file/storage transcription service. The Scribe skill in the partner-built Zoom plugin for Claude (anthropics/knowledge-work-plugins repository) tracks drift, meaning mismatches and changes in names, documentation and API details. Its guidance can be followed in four steps.

**1. Note which credential names appear where.** According to the skill, Zoom's current docs use three sets of labels:

- The AI Services auth page says `API key` / `API secret`.
- The Build-platform credentials page says `SDK key` / `SDK secret`.
- The quickstart code reads `ZOOM_API_KEY` / `ZOOM_API_SECRET`.

**2. Confirm the labels before editing live code.** The skill regards these differences as naming drift between the portal and the documentation. Open the Zoom developer UI and verify the current credential labels there before changing production code.

**3. Go through the API watchpoints.** Five parts of the Scribe API surface are flagged as places to look for change:

- storage providers beyond `S3`
- the names of request fields in `config`
- conventions for webhook signature headers
- the schemas of response summaries and files
- support for languages and output formats

**4. Decide whether the skill itself needs another review.** Three events call for one. The first is a change to `api-hub/ai-services/methods/endpoints.json`. The second is another renaming of Build/API credentials in the AI Services docs, which would affect the list in step 1. The third is a change to the webhook or upload patterns in the quickstart sample.